**Q: A nuisance caller keeps ringing different people at our office, and I'd like our Zoom Phone integration to block the number for everyone at once. What scope does that call need?**

The endpoint is "Mark a phone number as blocked for all extensions", part of the Zoom Phone Inbound Blocked List APIs. The granular OAuth scopes reference in the partner-built Zoom plugin (anthropics/knowledge-work-plugins) maps it to `phone:update:inbound_blocked_for_all:admin` or `phone:update:inbound_blocked_for_all:master`. The action is `update`, and the resource, `inbound_blocked_for_all`, is separate from the `inbound_block_rule` resource used to add, update or delete an account's inbound block rules. Only the `:admin` and `:master` forms are listed for this endpoint.